"Model IDs and versioning" describes how naming works for Claude models, covering model IDs, aliases and pinned snapshots. Developers can read it at https://platform.claude.com/docs/en/about-claude/models/model-ids-and-versions. A model ID is the string that identifies a model on a platform: Claude Opus 5, for instance, is `claude-opus-5` on Microsoft Foundry and `global.anthropic.claude-opus-5` on Amazon Bedrock (bedrock-runtime). For the workings of aliases and pinned snapshots alongside such IDs, this is the page to consult.